**Claude Code cloud sessions, mobile and beta features under the BAA**

Claude Code cloud sessions are not covered under Anthropic's Business Associate Agreement (BAA), including sessions started from Claude Code on the web or from Claude Desktop. Claude Code in the Claude mobile app is not covered either. Four beta features share the same status: Claude Code Review, Claude Code Security, Claude Code Computer Use and Claude Code Remote Control. These exclusions apply to Claude Enterprise organizations that have accepted the BAA.